`updateViaUpdatesHost` changes where Claude Desktop on third-party (3P) reads its update feed. Set to `true`, it makes the app read the feed from `releases.claude.com` instead of `api.anthropic.com`, so updates stop depending on `api.anthropic.com`. The setting doesn't move the update binaries, which still come from `downloads.claude.ai`. A perimeter firewall for devices with this setting therefore allows `releases.claude.com` for the feed and keeps `downloads.claude.ai` for the binaries.